Counsel reading a status report at 7am should be able to tell at a glance which items are "fix this before a regulator notices" and which are "keep an eye on this." Anthropic's claude-for-legal regulatory-legal plugin aims for that by reporting pre-rule items in a separate bucket from real compliance gaps. The pre-rule group consists of entries typed `watch` or `comment-decision`, which merely track rules that are not yet final. Claude receives this reporting instruction from the gap-surfacer skill.